**Why rotating a repository token needs a lookup first**

A session ID alone does not name the repository whose token should change. In Claude Managed Agents (beta, Anthropic Java SDK) each mounted GitHub repository has a resource ID of its own, so rotation has two steps.

Step one obtains that ID, in this case from the first resource in the list:

```java
var listed = client.beta().sessions().resources().list(session.id());
var repoResourceId = listed.data().get(0).asGitHubRepository().id();
```

Step two hands the ID and the new token to `update`:

```java
client.beta().sessions().resources().update(repoResourceId, ResourceUpdateParams.builder()
    .sessionId(session.id())
    .authorizationToken("ghp_your_new_github_token")
    .build());
```